Incremental updates to a knowledge graph built with Claude follow three steps in the Claude Cookbook knowledge graph guide. When a new document arrives, extract its entities, resolve them against the existing canonical set (the deduplicated entities already in the graph) rather than against each other, and add only the new edges. An entity's summary is regenerated only when its set of source documents changes materially.